At least 30 days is how long a prompt sent to Claude Fable 5.2, and the completion the model returns, are retained by default. Automatic deletion follows, unless a safety investigation covers the data or the law requires Anthropic to keep it. This default is the data retention policy for Covered Models, the group of Claude models designated by Anthropic for additional safeguards, and it applies to each of them on every platform where it is available.